**Q: If a tool call is still open, does that mean my application owes it something?**

Not necessarily. Async tools in Claude Managed Agents (beta, select models) use two separate terms for the state of a call.

A call is **open** until it has a result. The term says only that the result is still missing.

A call **waits on you** while it needs a confirmation or a result from your application. In a self-hosted sandbox, the term also covers a call that needs a confirmation or a result from your worker.

The second state is the one that requires action. Your client has to answer each call that waits on you when its event arrives.